Sending an empty version string and sending no version at all are separate mistakes when calling Anthropic's Compliance API. The empty string, like any unavailable version, draws a 400 `invalid_request_error` regardless of endpoint. Omission is less consistent, because only some endpoints reject it with that 400 while the rest handle the call as version `2023-06-01`. Both mistakes concern the `anthropic-version` header, which every request must carry.